**Q: We've never bought a CRM and just keep track of customers informally. My understanding is that the CRM skill in Anthropic's Small Business plugin still works without one. Is that correct?**

Yes. When no connector is available, the `crm-autopilot` skill falls back to a built-in spreadsheet CRM, so a business with no customer relationship management tool can still use it.

A CRM is required only for the connected path, where the skill works with a linked tool. That requirement is a category rather than a single vendor: HubSpot, Monday.com, Salesforce or Zoho CRM all satisfy it, and none ranks above another. Salesforce is added by the owner as a custom connector and is not in the plugin's manifest. The skill can optionally use Calendar, Notion, RingEx Chat, Trello and Zoom as well.